A QA team runs a web testing bot that sends the same tool definitions on every request, and they want that repeated material cached. On the Claude API, the `cache_control` property sets a prompt-cache breakpoint at the tool definition that carries it, and it is available on all tools.

Their bot uses the browser use tool, a client toolset: one `tools` entry that declares a fixed set of member tools which the application runs. For `browser_toolset_20260801` and `computer_toolset_20260801`, `cache_control` goes on the toolset entry itself. It doesn't go inside `configs`, where each member accepts only `enabled` and `defer_loading`.

```json
{
  "type": "browser_toolset_20260801",
  "configs": {
    "javascript_exec": { "enabled": true }
  },
  "cache_control": { "type": "ephemeral" }
}
```

If the toolset's members are deferred, the breakpoint must move to a non-deferred tool, because deferred definitions are outside the cached prefix.